Marisol maintains an open-source library. Each new contributor who uses Claude Code gets a chat message from her listing the environment variables to set and the commands that are fine to run. She wrote those values into a file on her laptop, yet contributors still see none of them.

The right place is Claude Code's shared project settings file, `.claude/settings.json`, inside the project folder. It affects everyone working in the folder that contains it, and it is meant for team permissions, hooks, plugins and the environment variables the project needs.

The step she missed is the commit. The file reaches a teammate's clone and a cloud session (Claude Code running on a different machine) only if it is committed to version control. Until Marisol commits it, it is an ordinary file on her disk and nobody else has it.